The stop reason `refusal` can still appear on a Claude API stream that uses server-side fallback, the beta feature that retries a refused request on another model. It means that no model answered the request, so the application should discard the text that streamed. In the Python SDK, the stop reason is read from `event.delta.stop_reason` on the `message_delta` event.